A sales vice president at a building materials company has two questions before a rollout. Will a junior rep be able to pull up records through Claude that he can't open in Salesforce? And could Claude edit an opportunity without anyone checking?

Salesforce in Claude, the Salesforce-built plugin that brings Salesforce data and workflows into Claude, addresses both. Claude signs in as each user's own Salesforce account, so it sees only what that user's existing Salesforce permissions already allow; a record that the junior rep can't access in Salesforce isn't visible to Claude in his session. For edits, Claude by default asks the user to approve each proposed change before it is written to Salesforce. The plugin is in beta on all paid Claude plans for organizations that Salesforce approves through its beta sign-up.